**Which Claude 4.x models accept the text editor tool? IDs please, including any date suffixes.**

Six Claude 4-series models support the text editor tool (`str_replace_based_edit_tool`), the Anthropic-defined tool for viewing and editing files:

- `claude-opus-4-8`
- `claude-opus-4-7`
- `claude-opus-4-6`
- `claude-opus-4-5-20251101`
- `claude-sonnet-4-6`
- `claude-haiku-4-5-20251001`

That is four Opus models, one Sonnet and one Haiku. Two of the IDs end in a date: `claude-opus-4-5-20251101` and `claude-haiku-4-5-20251001`. Put the ID in the `model` field of your Messages API request and add the tool to `tools`. Newer models, such as `claude-opus-5-6` and `claude-haiku-5-5`, support the tool too.